A DevOps engineer set `CLAUDE_CODE_AUTO_MODE_SERVER` to `0` on company machines so that Code sessions in Claude Desktop would not send folder paths and user names to the model provider. The deployment is Claude Desktop on 3P through Amazon Bedrock Mantle, and Auto mode is allowed.

The variable stops doing that job on February 16, 2027, at 10 AM Pacific Time (18:00 UTC), when Claude Code's built-in safety check for Auto mode ends. From then on, sessions ask the provider to review Claude's actions even when the variable is `0`, and each request that asks for the review describes the session to the provider.

An organization that relies on the variable to keep those details from Code sessions away from its provider has to turn off **Allow Auto mode** (`autoModeEnabled`) before the built-in check ends.